**What shapes can show up in `incomplete_content`? Is the partial tool input safe to JSON-parse?**

It isn't safe. `partial_json` is a string holding the input so far, and it may be empty or invalid JSON. In the beta Messages API (`POST /v1/messages`), `incomplete_content` holds a block left out of `content` because the response stopped before it finished. There are five types:

- `incomplete_text`, with `text` and `citations` (nullable).
- `incomplete_thinking`, with `thinking`.
- `incomplete_tool_use`.
- `incomplete_server_tool_use`.
- `incomplete_mcp_tool_use`, which also has `server_name`.

The three tool-use types all carry `name`, `tool_use_id` and `partial_json`. Whatever the type, do not send the item back in a request.